The cold-start interview in Anthropic's `regulatory-legal` plugin (`claude-for-legal` repository) can be paused. A user says "pause", "stop" or "let me come back to this", and the skill has Claude save a partial configuration to this path:

```
~/.claude/plugins/config/claude-for-legal/regulatory-legal/CLAUDE.md
```

The file gets this comment at the top:

```
<!-- SETUP PAUSED AT: [section name] — run /regulatory-legal:cold-start-interview to resume -->
```

Fields not yet answered receive `[PENDING]` markers, which are distinct from `[PLACEHOLDER]` markers.